**Uploading a plugin version with `-F 'files=@...'` and my files don't seem to get picked up. What's wrong?**

The part name is the problem. Create Plugin Version, an endpoint of the Plugins API for Claude Enterprise organizations, takes a `multipart/form-data` body in which each file part must be named `files[]`. A part named plain `files` is not read. With cURL, attach each file like this:

```bash
-F 'files[]=@/path/to/file'
```

When you send one part per file, the part's filename is the file's path within the Plugin, which you can set explicitly:

```bash
-F 'files[]=@SKILL.md;filename=skills/review-pr/SKILL.md'
```

Alternatively, send a single `.zip` or `.plugin` archive that holds all the files. Either way, the upload must include the manifest, `.claude-plugin/plugin.json`.